**Parameter Validation (plugin-dev, mcp-integration)**

"Parameter Validation" is a pattern in the tool-usage guide of the mcp-integration skill, part of Anthropic's plugin-dev toolkit for Claude Code. It recommends that a plugin command check its inputs before calling a Model Context Protocol (MCP) tool. A failed check leads the command to ask the user for what is missing. A passed check leads to the call, with tool errors handled gracefully.

```markdown
Steps:
1. Check required parameters:
   - Title is not empty
   - Workspace ID is provided
   - Due date is valid format (YYYY-MM-DD)
2. If validation fails, ask user to provide missing data
3. If validation passes, call MCP tool
4. Handle tool errors gracefully
```